**Where does my sign-in actually get sent when I run `/steward` on Bitbucket? Does it ask me first?**

For `/ship` and `/steward`, the Claude Code commands that get a pull request ready to merge, Claude Code uses the host's web API on GitLab, Bitbucket, and Azure DevOps. Your sign-in, meaning git's token or password for the repository's HTTPS address or your `glab` token, goes to gitlab.com, api.bitbucket.org, dev.azure.com, or your self-hosted server. On public Bitbucket, that means api.bitbucket.org, and you won't be asked beforehand. Claude Code asks first only when the destination is a self-hosted server, so don't expect a prompt for the three public addresses.